**A billed test request hasn't appeared on your side yet**

Waiting a few hours for a request to show in your own Claude Console is within normal behavior for Linked billing (beta), even though the figures update roughly hourly. Once it arrives, a request that the customer paid for is counted as a request and its tokens are counted, but it adds nothing to what you spent. These are the **Requests**, **Tokens** and **Your spend** values on your User profiles page, `https://platform.claude.com/customers/user-profiles`.